**I manage our developer laptops and want Claude Code to install our in-house plugin on all of them. What do I configure, and how does it get to the machines?**

Use Claude Code managed settings. You can deliver them in one of three ways: server-managed settings, an MDM policy, or a `managed-settings.json` file. Two keys do the work. `extraKnownMarketplaces` registers your organization's marketplace, which is the Git repository whose `.claude-plugin/marketplace.json` lists the plugin. `enabledPlugins` installs plugins from that marketplace. Once the settings arrive, Claude Code on every machine that receives them gets the plugin. This is one of two rollout routes for organizations on a Team or Enterprise plan. The other, organization settings on claude.ai, is the one that reaches members in chat and Cowork.